**Q: I'd like Claude to speak up less across our whole Slack workspace. I saw `reply_mode` in the workspace resource's schema, so I can set `mention_only` there once and be done, can't I?**

No, the workspace will not accept it. The schema of `anthropic_beta_claude_tag_slack_workspace` in the Anthropic Terraform provider does list `settings.reply_mode`, which describes how Claude takes part in a channel and has four options: `automatic`, `mention_only`, `always_awake` and `thread`. Only a channel takes a reply mode, however. An update of a workspace that sends a value for `reply_mode` is refused, and an update of a workspace that sends null changes nothing. A mode such as `mention_only` has to be stored on a channel.